A developer at a wealth firm is reading through how a meeting-prep workflow hands out its data pulls. The email pull carries a date range, and he is unsure what range the retirement plan pull should get for an annual review.

It gets none. In the `/pre-meeting` skill of Anthropic's Claude for Financial Advisors plugin, the plan snapshot comes from the planning platform (MoneyGuide, for example) and has no review window, because it reads the household's plan as it stands right now.

The dispatch, meaning the hand-off of the pull to a subagent, states that fact in the place where a window would go. The skill rules out two alternatives. The spot is never left blank, and it is never filled with the review timeframe. Passing "annual" or "quarterly" would imply a lookback that the planning platform's snapshot doesn't have.